**A beekeeping log and a 600-token allowance**

Hive inspections get typed into a phone in the field, and the developer of this beekeeping log wants Claude Haiku 4.5 to reason briefly before suggesting next steps. The first draft allows 600 tokens of reasoning inside a 2,000-token reply.

That number is too low. On the Messages API, the setting is extended thinking, enabled with `thinking` type `"enabled"` and a `budget_tokens` value. The value has a floor of 1,024 tokens and must stay below `max_tokens`, which leaves space for the answer. In the Python SDK:

```python
response = client.messages.create(
    model="claude-haiku-4-5",
    max_tokens=2000,
    thinking={"type": "enabled", "budget_tokens": 1024},
    messages=[{"role": "user", "content": inspection_notes}],
)
```

The setting is deprecated. Claude 4.7 and later models don't support it and return a 400 error, so this request can't be reused on them unchanged. Adaptive thinking is the recommended alternative.